**Q: My browser agent keeps failing on one dropdown menu. That has to be a click accuracy problem, yes?**

Not necessarily. Anthropic's May 13, 2026 guide "Best practices for computer and browser use with Claude", which applies to the Claude 4.6 family and Opus 4.7, notes that some failures have nothing to do with click accuracy. Certain dropdown menus may invoke system-level UI that the browser viewport doesn't capture. The model appears to be failing the task, but it simply can't see the menu that it needs to interact with.

In cases like these, the guide says the model should rely on alternatives to clicking: JavaScript execution, keyboard navigation, or direct manipulation of the document object model (DOM).